**Required fields in a Go tool input struct**

*Question:* Hi all, first week with the Claude API. My tool's input struct has a `City` field with a plain `json:"city"` tag. I'd like to say that the field is mandatory and explain what it means. Is there a separate config for that?

*Answer:* It goes in the same struct tag. With the beta tool runner in the Anthropic Go SDK, you place a `jsonschema` tag beside the `json` tag:

```go
type GetWeatherInput struct {
    City string `json:"city" jsonschema:"required,description=The city name"`
}
```

`required` marks the field as mandatory, and `description=The city name` documents it. When this struct is the input type of the handler that you pass to `toolrunner.NewBetaToolFromJSONSchema`, the SDK reads these tags and generates the tool's schema from them.